Of the five review items for migrating from Claude Fable 5.1 to Claude Fable 5.2, four are conditional. The history check applies if your code builds the `messages` array itself. The model-switch check applies if a router or fallback moves conversations between models. The computer use change applies if you use `computer_20251124` outside Amazon Bedrock. The advisor update applies if you use the advisor tool with Claude Fable 5.2 as the executor, the model being advised. The fifth item, rerunning evals, carries no condition.